# Supplying Amazon Bedrock credentials to Claude Code from a command

Claude Code can call Amazon Bedrock with credentials from more than one place. By default it uses the ambient AWS credential chain, meaning whatever credentials the machine already makes available. The `awsCredentialExport` setting replaces that with the output of a command you write, which suits credentials that don't live in your `.aws` directory.

The value is a string holding a shell command line, and the key is valid in any settings file: user, project, local or managed.

```json
{
  "awsCredentialExport": "/bin/generate_aws_grant.sh"
}
```

The command prints credentials as JSON. Two layouts are accepted: the output shape of `aws sts`, and the flat shape that `aws configure export-credentials` produces. Claude Code applies the result to its own Bedrock client only. Shell commands that Claude runs during a session can still see your ambient credentials, so the setting does not hide them.

A related key, `awsAuthRefresh`, behaves differently. Claude Code checks the current credentials against STS and runs the refresh command only when that check fails. `awsCredentialExport` has no such check: whenever the key is set, Claude Code runs the command without looking at the ambient credentials first.

Bedrock sessions also interact with login policy. When a managed source on the machine sets `forceLoginMethod` to `"gateway"`, Claude Code stops accepting a leftover login, an API key, or an `apiKeyHelper` credential as a sign-in. A session that selects a cloud provider through `CLAUDE_CODE_USE_BEDROCK` or a similar environment variable doesn't need that gateway sign-in. The same exemption covers a session whose host app supplies the provider, such as Claude Desktop on 3P.